**I need to save an MCP tool's chart to disk. Where in the Claude response are the bytes and the file type?**

Look inside the `mcp_tool_result` block. With the MCP connector's `mcp-client-2026-11-21` beta header, each image appears in that block's `content` array as a base64 `image` block:

```json
{
  "type": "image",
  "source": {
    "type": "base64",
    "media_type": "image/png",
    "data": "iVBORw0KGgoAAAANSUhEUgAA..."
  }
}
```

Decode `source.data` for the bytes, and use `source.media_type` to choose the file extension.

Locate the result block by its `type`, not by position. The response can open with `mcp_tool_listing` blocks, which record a server's tool list. Check `type` on the inner blocks as well, since `content` also holds `text` blocks, including the one that replaces an image the API left out.